**Q: My reading is that the per-problem hints in `k12-lesson-differentiation` math worksheets appear only for the Below group, with one per problem at most. Have I got that right?**

Yes. In the math worksheets of Anthropic's `k12-lesson-differentiation` skill (anthropics/k12-teacher-skills), those supports are called scaffold blocks. Each problem N may have at most one, and they are used only on the Below tier, the below-grade-level group. The block sits directly above the problem it supports and is headed "For Problem N — ...". Its use follows the R4/R7 fade, where R4 and R7 are two of the skill's eight differentiation rules.

The scaffold is separate from the problem. The problem text is pulled from shared data and stays identical on all three tiers.